A developer at a logistics company has read a brief feature list for connecting an AI assistant to Kiteworks and wants the fuller reference material before she recommends it to her team. She needs to know where to look.

Documentation for the Kiteworks MCP Server is at https://developer.kiteworks.com/mcp-landing-page.htm. That address is the one behind the "Documentation" link on the plugin's Claude marketplace listing, and it sits on the developer.kiteworks.com domain, not on claude.com. The marketplace listing itself is a summary: it explains that the server lets Large Language Model (LLM) applications interact with Kiteworks through the Model Context Protocol (MCP) and names five key features, which are file management, folder operations, search, user information and OAuth 2.1 security.